**Coming from other OAuth providers, I revoke the refresh token and then the access token. Are both calls needed with Claude?**

Usually one suffices. In Claude Platform OAuth, which is a beta that might not suit production use, passing either an access token or a refresh token in the `token` parameter at `https://auth.claude.com/v1/oauth/revoke` ends the connection that the token belongs to, and all of that connection's tokens go with it.

One case behaves differently. If the connection was approved with the deprecated `org:billing_attribution` scope and you send its access token, that token alone ends. To end such a connection, send `connection_id` (an `ocon_` ID) or `user_profile_id` (a `uprof_` ID) in place of `token`.